An Admin API request that would leave a Claude Console organization with no admin is rejected. Removing the only admin with `DELETE /v1/organizations/users/{user_id}` is the kind of call that has this effect. Another person has to be given the admin role beforehand. The rejection is a 400 response, identified by the value `cannot_remove_last_rbac_role` in `error.details.error_code`.